**Only the foreman releases a purchase order**

On a construction procurement app, site workers ask a Claude Opus 5.6 agent to order materials, but large orders need the foreman's sign-off. The developer recently added Anthropic's system prompt text for reducing unnecessary check-ins, which includes this sentence:

```text
If the user knows and still says to go ahead, do it, unless a rule requires the approval or the stakes are very high.
```

Under that wording, an informed worker's go-ahead is normally sufficient. If an action needs approval no matter what the user says, state it as a rule in the system prompt, for example: "Large orders require the foreman's approval, even when the user says to proceed."

A prompt isn't a guarantee. Since this rule must always hold, the application should enforce it too, by having the ordering code reject large orders that lack a recorded sign-off.